**Kubernetes Secrets are locked down enough, surely. Why does everyone insist on a separate CA for the MCP tunnel?**

The reason is where the key ends up. When you supply a certificate authority (CA) and its key to a Claude Enterprise MCP tunnel, the private key lives inside the deployment. On Kubernetes, anyone able to read the namespace's Secrets can read it. On Docker Compose, the same is true for anyone with read access to `data/`. Create a CA used by this one tunnel only, and keep your company CA out of the deployment entirely. The steps for replacing your own CA put the CA key in the deployment, so they apply only to installs that originally supplied a CA and its key.